With Resumable Messages, Claude continues an interrupted response from the point where it stopped. Anthropic launched the feature on the Claude API in beta on December 22, 2026. Because it is a beta, a request that uses it has to carry the beta header `resumption-2026-10-08`. The date inside that header value differs from the launch date, so copy the string exactly as written and do not build it from December 22.